A product manager at a fitness studio, Daniel, is scoping a Flutter app for live group classes. Instructors need sound, camera and sharing, members want to type messages, and the owner asks about saving classes, broadcasting them and turning speech into text as it happens. Daniel needs to know whether the Zoom Video SDK for Flutter has building blocks for these.

According to the module map in the partner-built Zoom plugin for Claude (repository `anthropics/knowledge-work-plugins`), it does. Under "Media and session helpers", the map lists audio, video and share helpers, a chat helper and command channel, user and session helpers, and recording, live stream and live transcription helpers.

Daniel can match his list item by item. Sound, camera and sharing map to the audio, video and share helpers. Typed messages map to the chat helper. The owner's three requests map to recording, live stream and live transcription.